Before writing any integration code, an administrator named Sofia wants a quick terminal check of which Cowork sessions her company's staff have running in Anthropic's cloud.

The Compliance API's List remote sessions endpoint answers this with one GET request. Remote sessions are Cowork sessions that run in Anthropic-managed cloud environments.

```bash
curl https://api.anthropic.com/v1/compliance/apps/sessions/remote \
    -H 'anthropic-version: 2026-10-21' \
    -H "Authorization: Bearer $ANTHROPIC_COMPLIANCE_API_KEY"
```

The command sends the Compliance API key, held in the `ANTHROPIC_COMPLIANCE_API_KEY` environment variable, as a bearer token in the `Authorization` header, along with `anthropic-version: 2026-10-21`. With no filters, it spans every organization the key may read and returns up to 100 sessions, newest first, as metadata only; transcripts come from the messages endpoint.

If a covered organization, or the key's own, has compliance settings that do not allow listing its remote sessions, Sofia gets a 403 with `error_code` `organization_compliance_restricted` in `error.details` and no sessions.